Arjun supports a meeting bot that occasionally dies overnight and leaves nothing to investigate. He wants logs and crash records turned on at startup and looks for where such settings live.

They belong to the Zoom Meeting SDK's InitParam structure, as listed in the Meeting SDK Linux reference of the partner-built Zoom plugin (anthropics/knowledge-work-plugins):

```cpp
struct tagInitParam {
    const zchar_t* strWebDomain;        // "https://zoom.us"
    const zchar_t* strBrandingName;     // Custom branding name
    const zchar_t* strSupportUrl;       // Support URL
    SDK_LANGUAGE_ID emLanguageID;       // LANGUAGE_English, etc.
    bool enableGenerateDump;            // Enable crash dump
    bool enableLogByDefault;            // Enable logging
    unsigned int uiLogFileSize;         // Log file size (MB, default: 5)
    RawDataOptions rawdataOpts;         // Raw data options
    ConfigurableOptions obConfigOpts;   // Config options
    int wrapperType;                    // SDK wrapper type
};
```

Three fields answer Arjun's need: `enableGenerateDump` enables crash dumps, `enableLogByDefault` enables logging, and `uiLogFileSize` sets the log file size in MB, with a default of 5. The remaining fields cover the web domain, branding name, support URL, language, raw data options, config options and wrapper type.